**What does "At least one tool must have defer_loading=false. All tools cannot be deferred." mean? It's a 400 from the Claude API, and I was only trying to save as much context as possible.**

This `invalid_request_error` appears when every entry in `tools` has `defer_loading: true`, the tool search tool included. That flag keeps a tool out of context until Claude discovers it by searching, and it must never go on the search tool itself.

Remove the flag from the search tool's entry so it reads like this:

```json
{
  "type": "tool_search_tool_regex_20251119",
  "name": "tool_search_tool_regex"
}
```

The same rule covers the BM25 variant, `tool_search_tool_bm25_20251119`. Consider leaving your 3–5 most frequently used tools non-deferred too, so Claude can call them without searching first.